**Passing a `--config` key the plugin doesn't declare**

A mistyped or unknown option name does not stop a Claude Code plugin from installing. When you run `claude plugin install` with a `--config KEY=VALUE` flag whose key is missing from the `userConfig` options in the manifest, you end up with the plugin installed and the value unapplied. The sign of this is the output `⚠ Installed, but --config not applied: --config key "<key>" isn't declared in this plugin's userConfig.`, which is followed by the option keys the plugin actually declares.